Formality, energy and technical depth are three tone settings, each rated somewhere from low to high, that can describe how a rewritten piece of content sounds. Alongside them come named voice attributes, including Confident, Data-driven, Direct and Approachable, which account for particular edits such as adding numbers or cutting filler. Together these make up the vocabulary of the annotations in before-after-examples.md, a reference file of the Brand Voice plugin that Tribe AI built for Claude Cowork.